**`--model` selects the billed team on Claude apps gateway**

The `--model` flag is how a developer in a two-team pair group (an identity provider group whose gateway policy allows both teams' model ids) chooses who pays for a Claude Code session. Each team has its own model id in `gateway.yaml`, tied to that team's Amazon Bedrock application inference profile. The developer passes the id belonging to the team the work is for when starting the session:

```bash
claude --model data-claude-opus-4-8
```